# Questions and answers: ranges and product attribution in the Claude beta Analytics API

**Which call gives an organization-wide picture over several days?**
In the Claude platform's beta organization Analytics API, Get Activity Summaries does this. A request to `GET /v1/organizations/analytics/summaries` returns activity summaries for the whole organization over a date range.

**Which call gives tokens over a range?**
Get Token Usage By Dimension, at `GET /v1/organizations/analytics/usage`, returns token usage across a date range and breaks it out by dimension.

**Why is a member's usage missing from `chat` and `cowork`?**
The member may have Chat and Cowork unified turned on, which places Cowork's features inside claude.ai chat. Under the `BetaAnalyticsUsageCostProductFilter` type, which names product surfaces, such a member's chat and Cowork usage is reported as `chat_cowork_unified` instead.

**Can `chat_cowork_unified` always be used as a filter?**
No. It is accepted only where Chat and Cowork unified is available.

**Does `claude_meetings` contain everything that Claude Meetings does?**
It does not. The value describes work that Claude Meetings runs for the organization rather than for a user account. Some of that organization work shows up under `claude_code`, including work from before the organization's reports began to show `claude_meetings`.

**Where does the rest of Claude Meetings usage go?**
It is reported as a member's own usage and not under `claude_meetings`. An example is Claude using a member's connectors in a meeting.